Arca Life Sciences, a Claude marketplace plugin also titled Arca FDA, Trials & PubMed, covers medical devices as one of its research areas. According to its listing, this includes 510(k) database search, PMA (premarket approval), predicate devices and substantial equivalence. It also includes GUDID, UDI, AI-enabled devices, EU MDR and IVDR. The plugin searches records but cannot file submissions.